A workplace systems administrator at a publishing house inherits a script that finds "the people in charge" by filtering for `admin`. It was written for a Console organization, and her company runs a Claude Enterprise organization.

The script calls the Claude API's beta List Users endpoint, `GET /v1/organizations/users`, where the values accepted by the `roles[]` filter depend on the organization type. Claude Enterprise organizations accept `user`, `owner`, `primary_owner`, `membership_admin` and `managed`. The value `admin` belongs to the set for Console and API organizations.

She swaps in Enterprise values, repeating the parameter so that either role matches (brackets URL-encoded):

```bash
curl "https://api.anthropic.com/v1/organizations/users?roles%5B%5D=owner&roles%5B%5D=primary_owner" \
    -H 'anthropic-version: 2026-10-21' \
    -H "Authorization: Bearer $ANTHROPIC_API_KEY"
```

Adding `membership_admin` as a third value would include members with that role as well.